The launch-your-agent skill, from Anthropic's repository anthropics/launch-your-agent, pairs founder concerns with Claude Managed Agents mechanisms during its boundaries question. "Don't let it rewrite our reference docs" maps to a memory store attached `read_only`. Compliance or data-residency concerns map to a self-hosted sandbox environment running on the founder's own infrastructure. Both are recorded as Next directions, the skill's entries for hardening to apply after the session.